**Q: A colleague says pairing Claude models is an easy config tweak that usually saves money. True?**

Not quite. Two Claude models can beat one in exactly two measured shapes:

- **Advisor:** a cheaper executor model runs the loop and consults a frontier model on hard decisions.
- **Orchestrator:** a frontier model plans and delegates bulk work to cheaper workers.

Both are architecture changes, so validate them as such, and neither wins automatically. The advisor pays when the capability gap is wide and the executor actually consults. The orchestrator helps only when there are many independent pieces to hand off. If the design routes a single conversation between models, it also takes on the model-switch costs: a cold prompt cache and, where thinking blocks are unreadable to the new model, lost reasoning.